A scheduled agent run that waits forever on a tool call is often waiting for an approval nobody is there to give. In the Claude Managed Agents beta, deployment runs fire with no client attached. A call pauses when its setting is `always_ask`, the MCP default, or when it is `auto` and no determination was made. The answer has to come from a webhook handler listening for `session.status_idled`. Deployments using async tools also call for listing events of `running` sessions, since that webhook might not arrive.